**Who puts the input spreadsheet where the agent can read it?**

Consider an agent in Claude Managed Agents (beta) that summarizes a spreadsheet at the start of each session. If its sandbox runs on your own hosts, getting the spreadsheet into place is your job: input files in a self-hosted sandbox are staged by you. The mechanism you might have used with Anthropic's managed sandbox is limited to cloud environments and stops working once you self-host. That mechanism is the `file` session resource.